Who decides how much Claude Haiku 5.5 thinks before it answers? By default the model does: it judges when thinking is needed and how much to do, a behavior called adaptive thinking. A developer who wants a different balance of quality, speed, and cost should reach first for the `effort` parameter. Switching thinking off entirely is also possible, only at `high` effort or below, by sending this in the Claude API request:

```json
"thinking": {"type": "disabled"}
```